**Q: Async tools in Claude Managed Agents: what changes when they're on, and what's the catch?**

Two behaviors come with them. First, the agent keeps working and answers messages while its tool calls run, so a user can get a reply during a long `bash` command. Second, an approval holds only its own call. If one tool call is waiting for a person to review it, that call waits and the agent's other work carries on.

The catch is cost: async tools can add to it. Turning them on is the general recommendation for a new Claude Managed Agents agent config, and they can be turned off.